Building a QBR deck from three months of meeting notes in a Google Drive folder is a job for Claude Cowork, but asking what a business review meeting should cover is a question for chat. Spreadsheet formulas split the same way: learning how to VLOOKUP something is chat, and converting all the VLOOKUP formulas in one's spreadsheets to INDEX MATCH is Claude Cowork. Both pairs come from Austin Lau, growth marketing lead at Anthropic.